**Marketplace `command` source in link mode (Claude Code)**

A marketplace `command` source is a Claude Code plugin source in which a command prints the directory holding the plugin's files. For a plugin installed from such a source in link mode, Claude Code stores links in `~/.claude/plugins` instead of a copy. The files themselves stay in the directory the command prints. Using a `command` source requires Claude Code v2.1.229 or later.